**Too early, half-formed or twice: three ways a tool can run unexpectedly**

Tools have effects, so an agent built on the Claude API with strict tool use (`strict: true`) or JSON outputs (`output_config.format`) needs to know each path by which a tool executes outside the normal sequence. In that sequence, client code runs a call only at `stop_reason: "tool_use"`, and on a stream only after `message_stop`.

**Too early.** The Claude SDK option `run_tools_eagerly` / `runToolsEagerly` lets a complete call run before the stop. The input is whole, but the response's `stop_reason` may not be known yet. A response that is later discarded may already have charged a card or written a row.

**Half-formed.** A stream helper's final message can end with a `tool_use` block whose input is incomplete. Older SDK tool runners can execute that call, so update the SDK. Current releases execute it as well in two situations: when code calls `generate_tool_call_response()` / `generateToolResponse()`, and when code adds the turn with `pushMessages()` or `setMessagesParams()`.

**Twice.** Claude Opus 5.6 and Claude Sonnet 5.6 return `stop_reason: "schema_enforcement_failed"` when the output never matches the schema. Sending the request again can succeed, and on a message thread it is sent as a new thread. Server tools can then run again. If the second attempt also fails, check that the prompt and the schema ask for the same keys and values.

| Risk | Trigger | Response |
|---|---|---|
| Early run | Eager option | Weigh it against the tool's effects |
| Incomplete input | Old runner or the named helpers | Update, and check `stop_reason` first |
| Repeat run | Resend | Expect server tools to run again |